**Three ways the Brand Voice guideline template says what not to do**

The guideline template in Tribe AI's Brand Voice plugin for Claude Cowork (from Anthropic's knowledge-work-plugins repository) gives negative guidance at several scales. Three of them are compared below.

| Place in the template | Unit | What each entry contains |
|---|---|---|
| "We Are / We Are Not" table | A voice attribute | The attribute with a brief description, set against a counter stating what to avoid |
| "Language to Avoid" | A phrase or pattern | The anti-pattern, the problem it causes, and a better alternative |
| "Examples to Avoid" | A full example | The content, annotated with what is off-brand and how to fix it |

Of these three, only the first has a size requirement. The usage notes call for a minimum of 4 rows in "We Are / We Are Not", with 5 to 7 as the ideal.

"Examples to Avoid" is one half of "Content Examples". Its counterpart, "Excellent Examples", presents full pieces annotated with what makes them on-brand. Whether good or bad, each example must carry source attribution.

The materials that guidelines draw on are catalogued in the "Appendix: Sources" table, whose header and sample row read:

```markdown
| # | Source | Platform | Type | Date | Key Sections Used | Confidence |
|---|---|---|---|---|---|---|
| 1 | [title] | [platform] | [AUTHORITATIVE/OPERATIONAL/etc.] | [date] | [sections] | [H/M/L] |
```

In the last column, H, M and L stand for High, Medium and Low.